**Order of results and the end of a vault credential list**

Newest credentials come first on each page when a vault's credentials are listed with the Claude API's beta List Credentials endpoint (`GET /v1/vaults/{vault_id}/credentials`). They arrive as `BetaManagedAgentsCredential` objects inside an array, and that array is the response's `data` field. To tell whether more results remain, code checks the response's other field: a token points to the following page, while null marks the end. That second field is named `next_page`, and on the last page it reads:

```json
"next_page": null
```